**The "task" property in a prompt evaluation dataset**

In Claude Academy's "Building with the Claude API" course, `task` is the property carried by each object in the prompt evaluation dataset. Its value describes what Claude should accomplish. The dataset as a whole is an array of these JSON objects, and each task serves as an input to the prompt being evaluated. One entry looks like this:

```json
[
  {
    "task": "Create a Python function to extract the AWS account ID from an ARN"
  }
]
```